**`load_test_mode` and the database**

`load_test_mode`, the `gateway.yaml` block that load tests a Claude apps gateway with canned replies instead of provider calls, comes with a startup check on the gateway's database. With the mode on, the gateway refuses to start against a database in which any developer has already spent anything. Give the load-test deployment its own empty database. The block also requires Claude Code v2.1.282 or later on the gateway server.